A controller cannot verify compliance when a Data Processing Agreement gives it no audit rights, or limits those rights to third-party reports. The standard position for that situation is to accept SOC 2 Type II together with a right to audit upon cause. More generally, the agreement should give the controller the right to run audits and inspections, or to accept audit reports from third parties. This guidance comes from the DPA checklist in the compliance-check skill of Anthropic's legal plugin, which is not legal advice.